`[N non-text item(s) not shown]` is the entry that replaces non-text items inside a tool result in a Claude Compliance API local session transcript (a session on a user's machine, in a Claude Enterprise organization). Web search results and the output of the code execution tool are examples of such items. They are replaced by one entry, and the `tool_result` block's `truncated` is `true`. The matching tool call is still returned, with the search query or the code in its `input`.